`flight-search` is the flight component of Amadeus Travel Builder, a Claude plugin made by Amadeus. It is for writing application code that calls the Amadeus Travel Builder APIs to search flights. A single call returns priced offers from multiple airlines, and the supported searches include one-way trips, return trips and complex multi-city itineraries.